The repository https://github.com/anthropics/axt-verify hosts `axt-verify`, the open-source verifier that Anthropic publishes for the Access Transparency transparency log, a beta feature read through the Compliance API. The tool checks signed checkpoints (statements committing to every log entry so far) and the proofs that events are in the log. It requires `ANTHROPIC_COMPLIANCE_ACCESS_KEY` to be set. With `--save FILE` it writes the checkpoint a run verified, verbatim, and with `--from FILE` a later run makes the log prove that it still extends that checkpoint.